A journalist covering Japan's technology workforce wants to know what actually pushes a company toward AI coding tools. He is looking for a firm that described its own problem before making the change.

Classmethod, a Japanese cloud integrator, did so in Anthropic's customer story about its adoption of Claude Code, an AI agentic coding tool. Describing the earlier period, Classmethod said: "Engineers were unable to dedicate sufficient time to the tasks they should be focusing on."

The story explained the pressure in terms of hours. The gap between available developer hours and project requirements continued to widen, threatening Classmethod's ability to deliver on client expectations while maintaining code quality. The team saw an opportunity to change how engineers allocated their time, so that they could focus more on strategic and creative initiatives alongside core development work.